The cloud browser in Claude is a browser that runs on Anthropic's servers. A user can take control of it for a step such as signing in to a site and then hand it back to Claude. Claude can't use the browser while the user is in control, but it can see what the user enters. The feature is in beta and is rolling out gradually on Pro, Max, and Ultra plans, on web, desktop, and mobile.